A bike-share operator switches mapping vendors. The developer stores the new key for the fleet-rebalancing agent, adds the vendor's domain to the key's host list, and considers the migration finished. The next run fails to contact the vendor.

Half the configuration is missing. In Claude Managed Agents (beta), `allowed_hosts` within `networking` on an `environment_variable` vault credential controls which requests use the secret. Which requests are allowed is a separate matter: for the agent to reach a domain, the domain must also be permitted at the environment level.

A secret-substituted request, one where the sandbox's placeholder is swapped for the real key at egress, succeeds only if both levels include the domain. Each level can include it through `unrestricted` networking or by listing it explicitly in `allowed_hosts`. The fix is to allow the vendor's domain in the environment as well as on the credential.